**Q: My self-hosted runner now prints a warning about `--release-idle-session-min` at startup. I didn't touch the launch script. Did the flag's behavior change?**

The behavior is the same, and only the warning is new. Claude Code 2.1.318 (November 4, 2026) added a startup warning to the self-hosted runner for two cases.

In the first, `--release-idle-session-min` is the last argument and has no value. The flag is still ignored, as before. In the second, the flag's value consists only of spaces. That value is still read as `0`.

The two mistakes have different results, so look at which one your launch script makes. To clear the warning, give `--release-idle-session-min` the value you intend, or remove the flag if you don't need it.